**Letting Claude reach Outlook, SharePoint, OneDrive and Teams**

Someone who wants Claude to read their Outlook calendar and email, look through SharePoint documents and OneDrive files, or search Teams conversations does not need a separate integration for each of these. One connector covers all of them. To find it, the user opens Settings > Connectors in Claude and looks for the entry called the Microsoft 365 connector.